An inventory assistant for warehouses runs on Claude Sonnet 5.5, and its tool list used to grow whenever a plugin connected mid-chat. After fixing that, the team reruns its eval and argues over what result counts as finished.

Preserved thinking in the Claude API records the `tools` set, the `system` prompt and earlier messages in each `thinking` block's `signature`, so a changing tool list broke replayed reasoning. The team's rerun is Arm 3 of the three-arm protocol: the fixed harness with `drop_block` set in the eval runner. Its target has two parts. First, the test slice shows no `prefix_binding_mismatch` entries in `input_transformations`. Second, the eval score is within noise of Arm 1, the existing score of the harness before the fixes. The team also confirms that the slice replays thinking on most turns, because a slice without replayed thinking shows zero and proves nothing.